**Q: When iCapital and Addepar both report a fund, iCapital's number wins in the alts-brief skill, right?**

A: No. In the alts-brief skill of Claude for Financial Advisors, no alts platform outranks another. For a fund reported by several platforms, the figure used is settled field by field, in this order:

1. A field only one platform returns comes from that platform.
2. Figures at different as-of dates (the date each figure is stated for) are lag, and the latest is used.
3. Figures that agree at the same as-of date are written once and labeled with every platform that gave them.
4. Figures that disagree at the same as-of date are a genuine conflict.

Only the fourth case stops the brief for the advisor, who is asked which figure is right.